**Members who belong to an Enterprise organization but take up no seat**

A person can be a member of a Claude Enterprise organization without counting toward its seat limit. The trade-off is access: for as long as they hold no seat, Claude is unavailable to them, and it comes back only when a seat is reassigned. Their membership in the organization continues throughout. In Organization settings > Members, this state is labeled "No seat assigned."